**What to do on the call that has no bytes**

Fatima's finance connector ran its save logic as soon as Claude called the tool, and it created empty records. Under the experimental MCP extension `io.modelcontextprotocol/files`, the first `tools/call` of an upload carries the file's details and no bytes:

```json
{
  "name": "save_to_folder",
  "arguments": {
    "folderId": "fld_8c1a",
    "file": {
      "id": "file-1",
      "name": "Q3 report.pdf",
      "mimeType": "application/pdf",
      "size": 41204133,
      "digest": {
        "algorithm": "sha-256",
        "value": "uU0nuZNNPgilLlLX2n2r-sSE7-N6U4D6ZVe-_rYh2sU"
      }
    }
  }
}
```

On this call her MCP server should check that the user can write to the destination, then check the quota, the type, and the size. If it can take the file, it doesn't run the tool yet. It responds with an upload request, a result that asks Claude to send the file. The tool runs on Claude's second call, which repeats the same arguments after the bytes reach storage. This applies to connectors added from the Connectors Directory that serve MCP revision 2026-07-28.